**Worked example: measuring a corpus before configuring tool clearing**

The Claude Cookbook context engineering notebook (March 20, 2026) sizes its documents with the Anthropic Python SDK and `claude-sonnet-4-6`. It obtains each count from `client.messages.count_tokens` and stores the answer in an in-memory dict, so that repeat runs are fast.

```python
import anthropic

client = anthropic.Anthropic()
MODEL = "claude-sonnet-4-6"

_token_cache: dict[str, int] = {}

def count_tokens(text: str) -> int:
    if text not in _token_cache:
        _token_cache[text] = client.messages.count_tokens(
            model=MODEL, messages=[{"role": "user", "content": text}]
        ).input_tokens
    return _token_cache[text]
```

Run over eight synthetic reviews of model organisms for aging research, the function reported about 41,000 tokens per document and about 328,955 in total. A research agent that reads all eight takes in roughly 320K tokens of tool results. That volume is deep in the range where context rot, the loss of accurate recall as context grows, hurts performance. Since most of it could be re-read on demand, this part of the workload is a clearing problem. The agent's commentary and the user's follow-ups are a separate compaction problem, and carrying Session 1 findings into Session 2 is a memory problem.

Tool-result clearing replaces old tool outputs with placeholders. On the Claude API its identifier is `clear_tool_uses_20250919`, and it requires the beta header `context-management-2025-06-27`. It fires on the server when a token threshold is reached. The `trigger` option sets that threshold and defaults to 100K tokens, which three of these documents together already exceed. The `keep` option defaults to 3 tool uses. The remaining options are `clear_at_least`, `exclude_tools` and `clear_tool_inputs`.